**Which fields of the Claude Platform OAuth PAR request can I make constants, rather than computing them per customer?**

Four parameters sent to the pushed authorization request (PAR) endpoint of Claude Platform OAuth (beta) have fixed values:

```
response_type=code
code_challenge_method=S256
connection_type=organization_shared
connection_auth_target=platform
```

`response_type=code` goes with the authorization code that the callback delivers, and `S256` goes with the SHA-256-based `code_challenge`. `organization_shared` means that an administrator approves the connection for a whole organization. `platform` means that the connection's requests route to the owner of the OAuth app.

By contrast, `state` is random and single-use, `code_challenge` is derived from your `code_verifier`, and `user_profile_id` represents the customer. For sign-in requests, "Sign-in scopes, tokens, and claims" takes precedence where it differs.